When a Westlaw or CourtListener search for a particular rule or case comes back nearly empty, an AI assistant could pad the results with citations drawn from the web or from its training. The legal-clinic plugin for law school clinics, in Anthropic's claude-for-legal repository, prohibits Claude from doing that unasked. Claude is instead instructed to report the thin result from the configured tool and halt there. The plugin's `research-start` skill, which produces research roadmaps for students, names this rule "No silent supplement."